A delay of a few minutes is possible between making a call and seeing its usage data in the Claude Console. Someone who has just finished setting up Claude Models on Google Cloud (Anthropic managed) and sent a first API request may therefore find nothing recorded yet. The place where this empty state shows up is the Claude Console's Usage page.